# Letter to a front-end engineer joining a Claude API project

Welcome. Much of your work will concern the seconds between a user's request and Claude's finished reply, so here is how we think about them.

Three levers act on what a user sees while waiting: streaming the requests they are watching, filling the thinking phase, and acting on long tool inputs as they stream. All three change how long the wait feels more than how long it lasts. We still run our eval on each one, exactly as we do for any other latency change.

Start with streaming. An unstreamed request makes the reader wait for the last output; a streamed one lets them begin at the first visible output. You will notice that a streamed reply can still open with seconds of nothing when the model thinks first. Streaming does not cover that gap on its own.

The gap can be filled from either side. The API side is the `display` field on the thinking configuration, which decides what streams during thinking. Your side is the application: a status line naming the tool currently in use, or, in a voice product, a short spoken holding phrase at the moment a tool call starts.

The third lever matters for our own tools with long inputs, such as the one that saves a draft document. Eager input streaming, also called fine-grained tool streaming, works on user-defined tools and lets you render the input while Claude is still composing it. Expect that input to be invalid JSON sometimes, and make sure it is handled before the tool executes. Limit early display to actions that can be undone; a preview pane qualifies.